**Does an Owner's clear keep the comment when a Can manage clear wouldn't?**

*My understanding is that on the claude.ai Security posture page, a clear by someone with Can manage wipes the comment, while an Owner's clear preserves it. Should I route these through our Owner?*

Routing it through the Owner won't save the comment. Clearing an attestation deletes its comment no matter who performs the clear, and the deletion cannot be undone.

These members can clear an attestation:

- An **Owner**
- A **Primary owner**
- A member whose custom role has **Owner access**
- A member whose custom role has **Can manage** in the **Security posture** row of its **Admin permissions** tab

A member with only **Can view** cannot clear anything. If you need the comment's wording later, copy it somewhere else before anyone clears the attestation.